**Empty read-only files that block a name in a Claude Code project**

On Linux or WSL2, an attempt to create a file or folder can fail because an empty, read-only file already holds the name, and the failure can persist into later sessions until that file is deleted. Such files come from Claude Code's Bash sandboxing: during a sandboxed command, they can occupy denied paths, protected paths among them, that had no file before. Sending a session to the background while a sandboxed background command still runs is one way they get left over. These 0-byte files are the sandbox's placeholder files.